**Comparison: What Four Enterprises Gave Claude Code and What They Kept**

In IDC's study of four U.S. organizations, the IDC Business Value Solution Brief for Claude Code, sponsored by Anthropic, work was divided between the coding agent and the employees.

**Work that went to Claude Code.** The organizations handed it more of the routine work of the software development life cycle (SDLC). IDC reported that the time savings appeared throughout the SDLC, on tasks including repetitive coding, design, debugging, and testing. Boilerplate took up less of developers' time.

**Work that stayed with employees.** Product direction, prioritization, compliance decisions, and other critical work remained with people. The study names product direction, prioritization, and compliance among the areas where human judgment still matters most.

**Work that absorbed the freed capacity.** IDC found that the enterprises faced sustained pressure to deliver software faster, to modernize systems that were aging, and to accomplish more with their existing engineers. All four redirected the capacity they gained, with backlog, technical debt, modernization, and experimentation among the destinations.

**Changes the study reported in delivery.** Feature development became faster, and the number of releases per application per year increased. Onboarding to legacy or unfamiliar code also became faster, and it involved fewer escalations.